A stored credential with `mcp_server_url` set to `https://MCP.example.com:443/tools/` still applies to a Model Context Protocol (MCP) server that the agent declares with `url` set to `https://mcp.example.com/tools`. The uppercase host, the explicit default port and the final slash make no difference in Claude Managed Agents (beta). Before a credential from a vault (a registered credential collection) is matched, scheme and host are lowercased on both sides, and default ports and trailing slashes are removed. Paths, subdomains and non-default ports must still agree after this URL normalization.